**Questions about passing files and data in Claude Code 2.1.327**

*What is the new way to point Claude Code at files in VS Code?*
Select files or folders in the Explorer, right-click and choose "Claude Code: Add to Chat". The command, added in 2.1.327, @-mentions the selection in the chat.

*Why does @-mention file search in VS Code behave differently?*
The release sped up that search in large workspaces, provided `rg` is on your `PATH`. Results now rank much as in the terminal, and typos are tolerated less.

*Why did Claude in Chrome decline to upload a file?*
Since 2.1.327 it refuses to upload some credential files. Attach those files to the page yourself.

*Why was a Bash command with a large variable denied?*
Claude Code now denies Bash commands whose variables expand to very long text. The message gives two ways forward: use shorter values, or use a file.

*Why do MCP server logs show less than before?*
Elicitation requests and hook answers are no longer logged in full. For each one, the log keeps the mode, the action and the names of the fields.

*Can a plugin's permission hook override the deny rules of `claude plugin eval`?*
No. From 2.1.327 that command keeps its deny rules over the hook, and it flags the calls that the hook let through.